**Why can sandboxed commands in Claude Code still use my npm and Docker logins when AWS is hidden? What else isn't protected?**

That's deliberate. Claude Code's Bash sandbox leaves credentials for npm, the GitHub CLI, Git over HTTPS, Docker, and Kubernetes readable, because everyday commands use them. The default hidden list (macOS, Linux, and WSL2, v2.1.341 or later) also doesn't cover environment variables, the macOS Keychain, API keys saved in `~/.claude.json`, or credentials stored in other locations. On WSL2, credentials in your Windows profile fall outside it as well. To protect another file or an environment variable, add your own entry. For a file, that can be a `deny` entry for its path in `sandbox.credentials.files` in `~/.claude/settings.json`.